One declined request can total $0.125 or $0.205 in USD, a gap of $0.08. Suppose Claude Opus 5.5, at $4 per million input tokens, declines 20,000 uncached tokens before any output. Claude Opus 4.8 then receives the same token count at $5 per million ($0.10) and writes 1,000 output tokens at $25 per million ($0.025). The retry alone gives the lower total. The higher one applies when the refusal is billed under Claude Platform's refusals and fallback pricing.